A week-old bug report for a book-club discussion bot includes the response `id` of the turn just before costs jumped. The developer who picks it up plans to replay the next message and ask the API what differed from that old turn.

That plan runs into a limit of cache diagnostics on the Messages API. The feature finds the earlier request through a fingerprint, a stored set of hashes and token-count estimates that is keyed by the response `id`. Fingerprints have limited retention and expire after a short period. When too much time has passed, the lookup for `previous_message_id` typically yields `previous_message_not_found`.

Comparisons belong between closely spaced requests. To reproduce the bug, send the first request again with `diagnostics` set to `{"previous_message_id": null}`, then promptly send the second with the fresh response `id`, and read `cache_miss_reason` on that second response.